**Company hooks in a job with nobody watching**

A release engineer schedules `claude -p` to run overnight and wonders what happens to his organization's hooks when no one is there to approve them.

That job is a non-interactive run, as are Agent SDK sessions and sessions in the VS Code extension's chat panel or the desktop app's Code tab. Claude Code can't show the security approval dialog there. Server-managed settings (Teams and Enterprise central configuration) that would require approval usually apply for that run if a gateway sent them, or if the sending organization meets the machine's conditions: `forceLoginOrgUUID` is unset or includes the organization and, on v2.1.337 or later with that key unset, `allowedAdminConsoleOrgUUIDs` is unset or includes it.

Claude Code doesn't record the settings as approved and usually doesn't cache them, so the next night's run must fetch them again.